**Is one decorator enough for every Claude tool runner tool in Python, sync or async?**

No, the Anthropic Python SDK has two, and the client you use decides between them. `@beta_tool` goes on an ordinary `def` function. With the async client, `@beta_async_tool` takes its place, and the function is declared with `async def`. Both define tools for the tool runner, the beta helper that runs tools when Claude calls them.

```python
@beta_tool
def calculate_sum(a: int, b: int) -> str:
    """Add two numbers together."""
    return str(a + b)
```

The async-client version changes the first two lines:

```python
@beta_async_tool
async def calculate_sum(a: int, b: int) -> str:
    """Add two numbers together."""
    return str(a + b)
```